**Q: If I lock down mods across the company, will Claude Code stop supporting `AGENTS.md`? I heard that feature is a mod too.**

It is a mod, but it keeps working. `AGENTS.md` support is one of the mods built into Claude Code, and built-in mods aren't affected by the four managed settings that limit mods: `allowManagedModsOnly`, `allowManagedHooksOnly`, `disableAllHooks`, and `disableSideloadFlags`. Even `disableAllHooks`, which stops the mods in every installed plugin including your organization's, leaves them running. The reverse also follows: none of those four settings turns a built-in mod off. Each built-in mod has its own switch for that.